A platform engineer at a mid-sized manufacturer began with five functions that Claude could call from her Claude Agent SDK application. Each department then asked for its own: purchasing, maintenance, shipping, quality control. The list has become long, and she has begun writing code that guesses from keywords which functions to hand over for each request.

The Claude Agent SDK has a feature for scaling to many tools, called tool search, which loads tools on demand. It suits her case because a given request, such as a question about a late delivery, concerns only a few of the functions. Her functions are custom tools, defined with `@tool` in Python or `tool()` in TypeScript and wrapped in the SDK's in-process MCP server. She can use tool search for on-demand loading in place of her keyword-guessing code.